Wei's company sets `CLAUDE_CODE_USE_BEDROCK`, so his Claude Code sessions use Claude models from the Amazon Bedrock catalog. He asks Claude to look online for a library's migration guide and it can't run a search, so he has been pasting pages into the terminal.

Web search isn't available in Claude Code on Amazon Bedrock. The alternative for web lookups is the WebFetch tool with a specific URL: Wei gives Claude the guide's address and asks it to fetch that page.

Several other features are missing on Amazon Bedrock too. Everything that requires a Claude subscription (a claude.ai sign-in) is unavailable, such as cloud sessions and Remote Control, with Desktop as a partial exception through Claude Desktop on 3P. Also unavailable are fast mode, the deprecated Advisor, Channels, the analytics dashboard, server-managed settings, and the `/design-sync` and `/import` commands.